Amara leads a Model Context Protocol (MCP) Working Group whose proposal became ready two months before a specification release. She is holding it on her laptop, unsure whether anyone will take it now, and she wonders if its being merely informational earns an earlier hearing.

SEP-3398, the MCP release cycle proposal accepted 2026-10-14, separates submitting from reviewing. Submissions to the SEP review queue can be made throughout the year, so Amara can submit today. Scheduled pre-reviews and formal reviews, however, happen within the Core Maintainer review window, which opens 6 months before release and closes at soft freeze, 2.5 months before release.

The window applies to Standards Track, Extensions Track, Process and Informational SEPs alike. This cycle's window has closed, so her review waits for the next one, which opens on the current release day.